**Q: We sign in to our servers with Kerberos and SSH certificates through our own OpenSSH build. Will Claude Desktop's remote sessions respect that, or do I have to reconfigure everything?**

A: On macOS and Linux, Claude Desktop makes SSH remote session connections with the device's OpenSSH client by default. Authentication therefore uses the Kerberos (GSSAPI), certificate, and `ssh_config` support of your organization's own OpenSSH build. Windows works differently: there, the default SSH client depends on the host, so the OpenSSH client isn't guaranteed to be the one that connects. If you want one client for every host, set `sshTransport` (Claude Desktop 1.52386.0 or later), where `system-openssh` selects the device's OpenSSH client.